# How to route response blocks when Claude discovers a tool

An agent loop that dispatches on block type needs a rule for each block that the Claude API's tool search tool produces. Tool search is the server-side feature, on Claude 4.5 and later models, that finds tools marked `defer_loading: true`. A turn in which Claude searches and then uses a result stops with `stop_reason: "tool_use"` and contains these blocks, possibly with `text` blocks between them:

| Block | Meaning | Action |
|---|---|---|
| `server_tool_use` | The search call, ID `srvtoolu_...` | Never answer it, since Anthropic's servers run it |
| `tool_search_tool_result` | Results linked by `tool_use_id` | Keep it in history as is |
| `tool_use` | Call to a discovered tool | Run it and send a `tool_result` |

In Python, with the assistant content held as JSON-shaped dicts and `run_tool` being the app's own executor that returns `tool_result` content, the rule is a single filter:

```python
messages.append({"role": "assistant", "content": content})  # unchanged

results = [
    {
        "type": "tool_result",
        "tool_use_id": block["id"],
        "content": run_tool(block["name"], block["input"]),
    }
    for block in content
    if block["type"] == "tool_use"
]
messages.append({"role": "user", "content": results})
```

The results block is preserved because of what it holds: a nested `tool_search_tool_search_result` object whose `tool_references` array names the discovered tools, for example `{"type": "tool_reference", "tool_name": "get_weather"}`. Deferred tools are excluded from the system-prompt prefix, so a discovered definition reaches Claude through the conversation. The API appends the reference inline and expands it to the full definition before passing it to Claude.